**Giving a common area a calling plan in Zoom Phone, and taking it away**

Removing a calling plan from a Zoom Phone common area is done by plan type, which goes at the end of the URL:

```
DELETE /phone/common_areas/{commonAreaId}/calling_plans/{type}
```

This request carries the operation ID `unassignCallingPlansFromCommonArea`. The opposite action, granting calling plans, has no `{type}` in its path and uses POST on `/phone/common_areas/{commonAreaId}/calling_plans`. The Zoom Phone API calls that one `assignCallingPlansToCommonArea` and files both under its Common Areas tag.